A system prompt and a model string are only part of a Claude-powered app. Between receiving an input and calling Claude, the app may assemble context, wire up tools and handle retries, and an eval needs to run through all of it. A test script that copies the prompt and model into its own Claude API request skips those steps. For that reason the claude-api skill's build-eval workflow has the eval runner, the script that feeds each test input to the app, go through the app instead of rebuilding the call.